A ticketing company is retiring the bucket that receives workspace data for its event-recommendation bot. The developer's teardown script revokes Anthropic's access first and handles everything else in parallel, while the bot is still serving traffic.

The bucket is customer-owned storage for Enterprise Frontier Safeguards (EFS, in beta), and you can indeed remove Anthropic's access to it. The risk lies with Sealed Safety Data, the prompts, responses, and model reasoning encrypted in Anthropic's format, for which EFS requires your bucket. Once access is removed, requests in the affected workspace may be refused until access is restored, so the live bot could stop getting answers.

The supported way is to follow the "Stop using your bucket" steps, and to follow them in order. This holds for both Amazon S3 and Google Cloud Storage, so the developer drops the parallel script and works through the sequence.